# Code review: an `apiKeyHelper` script for Claude Code

Claude Code's `apiKeyHelper` setting names a command that Claude Code runs to obtain an API key. This script was submitted with the note: "Claude Code says `Your apiKeyHelper script is failing`. I ran `/login` and nothing changed."

```bash
#!/bin/sh
echo "Loading key..."
cat "$HOME/key.txt"
```

**Comment 1: the `echo` line breaks the helper.** The command has to print only the key to stdout, as a single token of printable ASCII no longer than 16,384 characters, and it has to exit with code 0. The log line is extra output, as a login banner would be. Claude Code's terminal panel reports this case as `returned output that cannot be used as an API key` and explains what's wrong without repeating the output. Versions before v2.1.227 behaved differently: they trimmed surrounding whitespace and sent whatever the command printed.

**Comment 2: what the error means.** Claude Code ran the command and got no key back, so the request went out with a placeholder credential and the API rejected it with `401`. The panel distinguishes three causes: the command exited with an error or timed out, it printed nothing to stdout, or it printed something besides the key.

**Comment 3: `/login` can't help here.** The helper's output takes precedence over a saved login for as long as the setting is present. Run the configured command directly in your shell to reproduce the failure. Had it reported an expired session, the fix would be to re-authenticate with the credential provider, such as SSO or a secrets vault.

Revised script:

```bash
#!/bin/sh
cat "$HOME/key.txt"
```